**Taking one workspace out of a telemetry export (Claude Platform on AWS)**

Before removing a workspace from a telemetry destination, check how the destination's **Workspaces** option is set. If the destination uses an **All except** list, changing that list requires the IAM action `UpdateAccountTelemetryDestination`. If the option is **Selected**, send `DELETE /v1/organizations/telemetry_destinations/{id}/workspaces/{workspace_id}`, authorized by `RemoveTelemetryDestinationWorkspace` for the workspace in that path. Putting a workspace on a **Selected** destination uses `POST` on the identical route and needs `AddTelemetryDestinationWorkspace`.